**I turned fast mode off. Why am I still on Opus?**

*My thread was on Sonnet, I used fast mode for a bit, then sent `!fast off`. I expected Sonnet back, but the footers in Slack keep saying Opus.*

Sending `@Claude !fast off` restores standard speed, not your earlier model. In Claude Tag (Team and Enterprise plans), fast mode runs on Opus models, so Claude moved your Sonnet thread to Opus when you enabled it. The thread remains on Opus after fast mode ends. To go back, ask Claude in the thread:

```text
@Claude switch to Sonnet for the rest of this thread.
```

Naming the family gets the newest Sonnet your organization offers, so name the specific version if you were using a different one.